The `id` field, prefixed `plugin_`, is what to compare when checking for new entries in `GET /v1/organizations/plugins`, the list endpoint of the Plugins API for Claude Enterprise organizations. Keep the IDs from one complete listing, fetch the complete list again later, and treat any ID missing from the saved set as a new arrival. The `created_at[gt]` filter is unsuitable for this job. A plugin might enter the list with a `created_at` value older than the moment you last listed, so a timestamp cutoff would leave it out.